# Troubleshooting: Gmail is connected, but the work is in Drive, Docs, Sheets, or Slides

These entries are for people who have set up the Gmail connector in claude.ai and want Claude to work with other Google content. A connector links Claude to an outside service.

**You want Claude to find a file stored in Google Drive.**
The Gmail connector searches email. Searching Drive files and reading them is the job of the Google Drive connector, so that is the one to add. If the file arrived as an email attachment, there is another route: in a chat with code execution and file creation turned on, Claude can read Gmail attachments of up to 12 MB each, unless your organization's settings prevent it.

**You want to change a Google Doc, Sheet, or Slides deck.**
Live editing of Google Docs, Google Sheets, and Google Slides comes with the Google Workspace connectors. The support article "Use Google Workspace connectors" covers it: https://support.claude.com/en/articles/10166901-use-google-workspace-connectors

**Your Google Workspace admin asks what they need to set up.**
Send them that same article. The Google Workspace connectors have setup steps meant for a Google Workspace admin, and "Use Google Workspace connectors" is where those steps are described.

**Gmail is missing from your connector list on a Team or Enterprise plan.**
This one is settled inside Claude. On those two plans, Gmail stays out of the list until an Owner or Primary Owner enables it for the organization. Ask a person who holds one of those roles in your Claude organization.